A teacher who plans a lesson sets out the outputs, the steps and the criteria for success, and a teacher who assesses student work or reviews curriculum materials judges quality critically. Both abilities carry over directly when the collaborator is an AI system. Claude Academy's AI Fluency for K-12 Educators course connects them to the 4D Framework: the planning skill closely resembles the competency called Description, and the evaluating skill closely resembles Discernment.